A home-brewing advice app opens each chat with careful recipe planning on Claude Sonnet 5.5, then handles quick follow-ups such as "how many grams was that?" To cut costs, the developer stops Claude from reasoning up front once the recipe is settled. Her budget spreadsheet assumes that all the earlier reasoning drops off the bill at that point.

The spreadsheet needs a correction. After `thinking.type` changes in a Messages API conversation, thinking blocks kept from earlier turns are still billed as input. Sending `thinking={"type": "between_tools"}`, the thinking-off value that Claude Sonnet 5.5 takes at `high` effort or lower, removes up-front thinking from the new turns. It doesn't make the blocks retained from the planning phase free.

Her estimate should therefore count those kept blocks as input tokens on later requests. It should also allow for the cache miss on cached messages that the change causes. The switch belongs between turns, outside any tool loop.